**Q: Tab order in the report-builder workbook: fixed, with the summary first?**

Correct. The report-builder skill in Anthropic's small-business plugin uses a fixed tab order for its XLSX workbook. The skill's output template says order matters because owners open the first tab and often stop there.

1. **Summary** comes first. It shows the same metrics as the skill's chat summary, as a clean table with comparisons.
2. **One tab per metric group** follows, such as sales by location, AR aging (accounts receivable by how long it has been owed) and labor detail.
3. **Raw data** comes last, with everything pulled, unmodified.